**`methods` in a Claude Tag update: the sent list wins**

`methods`, like each list in a domain entry's `match`, is overwritten when an update includes it. The Claude Tag API (beta, Claude Enterprise organizations only) doesn't merge the new items with the stored ones. If a Bundle's allow entry lists `GET`, `HEAD`, and `OPTIONS` and should also permit `POST`, all four must be sent, as in this Python call:

```python
import anthropic

client = anthropic.Anthropic()

domain = client.beta.organization.claude_tag.bundles.domains.update(
    "apr_01Tk7mWb4XcQ9dF2yLs8Vn3e",
    bundle_id="capp_011CZkZjLP1cWxj5EtMmdgbq",
    match={"methods": ["GET", "HEAD", "OPTIONS", "POST"]},
)
```

Sending `["POST"]` alone would leave `POST` as the only item.